Knowing that a Claude Managed Agents tool call was allowed or paused does not tell you which permission policy decided it. That detail lives in a separate object found on most tool-use events, called `evaluation`, where `type` is `always_allow`, `always_ask` or `auto`. If the server judged the call itself under `auto`, its determination is nested inside as an `evaluated_permission` object. A paused (`ask`) or denied (`deny`) determination comes with a `reason_code`, as in this value:

```json
{"type": "auto", "evaluated_permission": {"type": "ask", "reason_code": "indeterminate"}}
```